A data engineer wants his coding agent to reach information and tools that live outside his repository, and he has found a dozen community connectors that promise to do it. He asks what they are built on and whether any of them will do. They are MCP servers. The Model Context Protocol (MCP) is an open standard released by Anthropic that standardizes how AI models connect with external data sources and tools. Integrating MCP servers with Claude Code adds context and functionality to a software development environment, which is what he is after. The answer to his second question is more cautious: Anthropic's guide "Scaling agentic coding across your organization" warns that, while the agentic coding ecosystem moves fast, not all MCP server integrations meet enterprise security standards.